How far a platform goes when ending zero data retention (ZDR) for a marked end customer depends on what its scheduled status check finds. Sometimes the listed action is just to stop ZDR: that is the case when a customer who had been `active` shows up as `pending`. In another case, the platform additionally removes the customer's eligibility mark and handles them as a customer without Enterprise Frontier Safeguards (EFS). That fuller response is triggered when `programs.efs.status` reads `rejected`.